**Counting web fetch and web search requests in the Claude Messages API**

To see how many web searches or web fetches a call to `POST /v1/messages` involved, read two numbers from the response of the Claude Messages API. The search count is `web_search_requests` and the fetch count is `web_fetch_requests`. Neither is a top-level field, and neither sits directly beside the token counts. They are grouped in the `server_tool_use` object, which is itself a member of `usage`:

```
usage.server_tool_use.web_search_requests
usage.server_tool_use.web_fetch_requests
```

A sample reply reports 0 for searches and 2 for fetches.